**Trying out a podcast transcript editor before release**

Two developers have built a desktop editor for podcast transcripts, and it uses Linked billing in Claude Platform OAuth. They want a few colleagues to try it first, then a release. They also wonder whether they can alter or remove the app later.

Claude Platform OAuth covers each goal for an app that uses Linked billing. The developers can add test users to the app, which suits the trial with colleagues. They can publish the app for the release. The app can also be changed or deleted. Anthropic's guide "Test and publish your app" covers these tasks:

https://platform.claude.com/docs/en/manage-claude/oauth-apps/linked-billing/test-and-publish

The release plan should account for beta status. Claude Platform OAuth is a Beta Service (prerelease software) that might not be suitable for production use, and its endpoints, parameters, and behavior can change during the beta.